Mei wrote a guide that runs a shell command to list the project's supported database versions and takes a service name as input. It works well in her coding sessions, but pull request reviews that use it never check versions.

Her guide is a skill, included in the root `REVIEW.md` of Claude Code's Code Review from a protected branch. Code Review doesn't run a skill's `!` commands, which inject command output. It replaces the whole line or block holding one with a placeholder. It also leaves `$ARGUMENTS` and other substitutions as written.

The fix is fixed text: Mei writes out the version list that the command would supply and replaces `$ARGUMENTS` with the service's name. Those edits also change how the skill works in Claude Code, so if teammates rely on the dynamic behavior, she copies the guidance into a file beside `REVIEW.md` and includes that.